**Adding a rule to an existing agent's instructions**

An analyst at a logistics firm wants her triage assistant to send anything about customs delays to the international desk. She was about to create a second assistant from scratch and swap IDs everywhere.

In Claude Managed Agents, she can update the existing agent instead. The Python SDK call takes the agent ID, the agent's current version and the new system prompt. Here `agent` is the object returned earlier by `client.beta.agents.create`, and `V1_SYSTEM` is its original prompt:

```python
AGENT_ID = agent.id
V2_SYSTEM = V1_SYSTEM + "\n\nRoute customs delays to the international desk."
agent = client.beta.agents.update(AGENT_ID, version=agent.version, system=V2_SYSTEM)
print(f"agent {AGENT_ID} now at v{agent.version}")
```

The returned agent keeps the same ID and carries the new version number, so updating v1 produces v2. Any caller that passes the bare agent ID, rather than a pinned version, starts using the new prompt on its very next session.